A report of what changed is the end product of one repeatable check available in the Claude marketplace. To get there, the check goes over the emails and links that an app sends for sign-up, password reset and invitations, and it includes reused links and links that were replaced. Proxy Mail QA is the plugin that provides this check, through its `auth-regression-pack` skill.